Upgrading Argo CD isn't on this quarter's plan at a municipal library network, whose cluster runs a release older than 3.1. Staff still want Claude Enterprise to search the internal holdings MCP server, and the engineer finds no place to enter the digest of the chart she verified.

Before Argo CD 3.1, the MCP tunnel chart is deployed through an Application `source` that has a `chart` field, and that form accepts a version only. Pinning takes two moves instead:

1. Copy the verified chart to a registry that the library controls and that has immutable tags.
2. Set the exact chart version in the Application.

Because the tag can't be changed in that registry, the version keeps referring to the verified copy. On Argo CD 3.1 or later, an `oci://` URL with the digest in `targetRevision` pins the chart directly.